Reach across every organization under a parent is the reason the Compliance API rejects certain keys with a 400. The keys concerned were created in a linked Claude Console organization with Enterprise Frontier Safeguards before the Compliance API turned on for that organization alone. The rejection carries the code `api_key_not_restricted_to_organization`. What ends it is a key restricted to that one organization: a newly created Console Admin API key, made in that organization and used to resend the request.